**Bringing Claude to private equity portfolios**

To drive the adoption of Claude across companies held by private equity firms, and to help those companies succeed with it, Anthropic partners with the firms themselves. Anthropic describes the arrangement this way: "We partner with private equity firms to drive Claude adoption and success in their portfolios." The name of this arrangement is the PE Partner program, where PE is short for private equity.